Text that a user places in project instructions, project documents or saved preferences, or code that the user selects, reaches Claude outside a message and might escape inspection by the organization's AI security server. System prompts and tool definitions are a firmer exclusion: they are never part of what the server receives. These boundaries apply to Inference hooks, the Claude Enterprise feature governing the inference requests behind a user's conversation or session.